**Protecting unsaved work ahead of a runner update**

To protect work that sessions haven't saved yet, operators preparing Claude Code self-hosted runners for v2.1.345 or later should save it whatever reason a session exits for. The place to do that is the `post-session` hook. A separate requirement, a new disk for every session, holds for fleets that use the `--push-outcome-on-release` flag. Both belong to the update preparation for self-hosted environments, which are offered in public beta to Team and Enterprise plans.